A project's `.claude/settings.json` and `.claude/settings.local.json` files can't turn on Claude Code's screen reader mode, the opt-in plain-text interface for screen readers. In those two files, Claude Code ignores the `axScreenReader` key, and it also ignores a `CLAUDE_AX_SCREEN_READER` value placed under `env`. What value either one holds makes no difference.